**Four checks before registering a receiver for organization events**

Before asking Anthropic to send events to a server, confirm four things. The server answers over HTTPS on port 443. It is addressed by a public domain name and not by IP. No other enabled organization webhook endpoint in the organization has that same address. At least one event type is chosen. The first three are requirements on the `url` field, and the last applies to `enabled_events`, when creating a Claude API organization webhook endpoint (beta).